`bearer`, `basic`, `gcp_service_account_key` and `oauth2_jwt_bearer` are the four Bundle credential types that the Claude Tag API can add, update and delete. The API is in beta, for Claude Enterprise organizations only. A request puts the type's name in `auth.type`, and the fields of that type sit next to it in the same `auth` object. A `basic` credential, for instance, looks like this:

```json
{
  "auth": {
    "type": "basic",
    "username": "YOUR_USERNAME",
    "password": "YOUR_PASSWORD"
  }
}
```